**Q: Checking my understanding of the Zoom Video SDK on Windows: to receive someone's raw frames, I subscribe through a pipe that belongs to that user and pick the resolution in the same call. Correct?**

A: Correct. In the VSDK_getRawVideo pattern given by the Zoom plugin for Claude, you ask the user object for its video pipe and then subscribe with a resolution and a delegate:

```cpp
IZoomVideoSDKRawDataPipe* pipe = user->GetVideoPipe();
pipe->subscribe(ZoomVideoSDKResolution_720P, videoCapture);
```

`GetVideoPipe()` returns an `IZoomVideoSDKRawDataPipe`. The first argument to `subscribe` is the resolution, here `ZoomVideoSDKResolution_720P`. The second, `videoCapture`, is an object that implements `IZoomVideoSDKRawDataPipeDelegate`, and its `onRawDataFrameReceived(YUVRawDataI420* data)` callback is where the raw YUV420 frames are read.